**Kristy Crabtree on the Burkina Faso teams continuing after the pilot**

Kristy Crabtree, global lead of technology for programs at the International Rescue Committee (IRC), said the IRC's Burkina Faso teams wanted to keep using their Claude-built health dashboards beyond the pilot. "The teams were clear that the pilot will conclude, but they want to keep going," she said in Anthropic's customer story on the IRC. She added: "They can no longer do without the insights these analyses provide." The dashboards are offline HTML files built with Claude Enterprise that visualize aggregate health facility data.